**Why is my workspace's setting missing from the channel update response?**

*Q: I set a guest policy on our Slack workspace with the Claude Tag API. Later I updated a channel in it, and the returned object doesn't show that policy. Did the workspace value fail to apply?*

A: Its absence doesn't signal a failure. When you update a Slack channel through the Claude Tag API (beta, Claude Enterprise organizations only), the response is the channel with the settings that it stores itself. Inherited settings, those that come from the workspace or the organization's Slack defaults, aren't included. A guest policy (what Claude does while a Slack guest is present) set on the workspace still applies to every channel that doesn't set its own. Read the response as the channel's stored values, not its full effective configuration.